**cURL or `ant` against Claude Models on Google Cloud (Anthropic managed), for telemetry destinations. What should I set, and what should I unset?**

On that platform, Google Cloud credentials authenticate all three routes: the SDK, the `ant` CLI and plain HTTP. For the CLI, skip `ant auth login` and clear other CLI credentials, such as `--profile` and `ANTHROPIC_API_KEY`. For cURL and other HTTP requests, use the base URL for organization-level routes, the one ending in `/claudeOrganization/invoke`. Your IAM role sets what you can do with destinations, which are the OTLP endpoints that receive Claude's spans. `roles/claude.admin` can add and change them, and `roles/claude.user` can view them with the API.